Asking the same question twice triggers only one Voyage AI embedding call in the Claude Cookbook's July 2, 2024 guide to RAG (retrieval augmented generation). The first time a query string appears, the Python code embeds it with `voyage-2`, matching the model that embedded the documents, and remembers the result under that exact text. Later searches for identical text reuse the stored vector. Every search also runs `self.save_db()`, so the remembered embeddings persist in the pickle file. The dict holding them is `query_cache`, which the `search` method of `SummaryIndexedVectorDB` reads and fills.